A Claude Enterprise organization that runs Cowork without Chat, with or without Cowork in the cloud, has an extra first step toward the merged experience: enabling the Chat capability. Organizations that have only Chat skip that step and don't need either Cowork capability turned on separately. All of them, including those already using Chat and Cowork together, need Cloud code execution and file creation on. The setting these paths lead to is Chat and Cowork unified, the new unified Claude experience.